**Q: I'm new to this and want to try creating an environment from my terminal with curl, straight against Anthropic's API. What URL and headers do I send?**

Send a POST to `https://api.anthropic.com/v1/environments`, the Claude API's beta Create Environment endpoint, with four headers: `Content-Type: application/json`, `anthropic-version: 2026-10-21`, `anthropic-beta: managed-agents-2026-04-01`, and `Authorization: Bearer $ANTHROPIC_API_KEY`. The last one carries your API key, read here from a shell variable.

```bash
curl https://api.anthropic.com/v1/environments \
    -H 'Content-Type: application/json' \
    -H 'anthropic-version: 2026-10-21' \
    -H 'anthropic-beta: managed-agents-2026-04-01' \
    -H "Authorization: Bearer $ANTHROPIC_API_KEY" \
    -d '{
          "name": "python-data-analysis",
          "description": "Python environment with data-analysis packages."
        }'
```

Keep double quotes around the `Authorization` header so your shell expands `$ANTHROPIC_API_KEY`. The `name` field is a string of 1 to 256 characters, while `config` and `description` are optional.